Displaying a tool call's input as it arrives from the Claude API, before the final message is ready, requires reading the fragments from the stream's events. In the Claude PHP SDK those fragments come on deltas of type `InputJSONDelta`. The value to show is `$event->delta->partialJSON`, with all four letters of `JSON` uppercase in the property name.

```php
// inside foreach ($stream as $event), on an InputJSONDelta:
echo $event->delta->partialJSON;
```